**Running an iOS app from a Claude Code project task**

If you want Claude to run your iOS app while it works on a task in a Claude Code project (public beta), how you connect your computer matters. The task's thread should run locally, and Remote Control needs to be switched on from the Claude desktop app, on a Mac. A folder can also be connected from a terminal with `claude remote-control`, but the desktop app route is the one this feature requires. With that in place, the thread can run your app in the iOS Simulator pane.